# Letter to a new teammate who inherited the untyped Claude API call

You asked about the odd function in our Go service that skips the typed methods of the Anthropic Go SDK. Here it is in reduced form:

```go
var result map[string]any
err := client.Post(context.Background(), "/unspecified", body, &result)
if err != nil {
	return err
}
```

Read the four arguments left to right: a context, the path of the undocumented endpoint (`"/unspecified"` is a placeholder), the request parameters, and a pointer to where the reply lands. The only return value is the error, so always check it.

You have room to change both ends. For `body`, the SDK takes an `io.Reader`, a `[]byte`, any value that `encoding/json` can serialize (a `map[string]any`, for instance), or one of its own "...Params" structs. For `result`, I picked a map because `encoding/json` can deserialize into it. A `[]byte`, an `*http.Response` or a model that the library defines are the other permitted kinds.

When something looks wrong, try the request option `option.WithDebugLog(nil)`, which might help while debugging. For a lasting view of traffic, our application registers an OpenTelemetry tracer provider. That registration is what makes the SDK emit a span for each request it sends, and we forward those spans to our observability platform.

Two more names will come up. If you are asked to add request middleware, reach for `option.WithMiddleware`. If the default `http.Client` has to be replaced by one of ours, pass it through `option.WithHTTPClient`.